`claude-haiku-4-5` names Claude Haiku 4.5 on Claude Platform on AWS, without the `anthropic.` prefix that Amazon Bedrock uses. The three forms compare as follows:

| Service | Model ID |
| --- | --- |
| Claude Platform on AWS | `claude-haiku-4-5` |
| Amazon Bedrock (`bedrock-mantle`) | `anthropic.claude-haiku-4-5` |
| Amazon Bedrock (`bedrock-runtime`) | `anthropic.claude-haiku-4-5-20251001-v1:0` |

The `bedrock-runtime` ID also takes a `us.` or `global.` inference profile prefix in front.